"They read forty pages and send back five lines," says the developer of a public-transit comparison site, looking at what her agent's helpers do all day. Each helper is a copy of the `claude-opus-5-6` lead, finding fare tables and copying out prices.

That pattern is typical of delegated research in a Claude Managed Agents (beta) multiagent session, where a coordinator agent hands tasks to others. The work is mostly searching, reading and extracting: it consumes many input tokens and calls for little hard reasoning. A copy spawned from `{"type": "self"}` uses the coordinator's model, so all that input goes through the large model. A cheaper model suits it better. She creates a worker agent on Claude Haiku 5.5 (or Claude Sonnet 5.6 if the worker needs more judgment) and adds it to the coordinator's roster next to `self`, where its tokens are billed at its own model's rates.